An accountant hears from IT that the Claude Office add-in went live ten minutes ago. She opens Excel, sees nothing new, and asks whether the rollout failed and where she should be looking.

A short wait does not mean failure. According to the setup wizard in Anthropic's claude-for-msft-365-install plugin, once an admin selects **Finish deployment** in the Microsoft 365 Admin Center, propagation to users takes up to 24 hours, though it is usually much faster. When the add-in lands, it appears under **Home → Add-ins** in Excel, Word and PowerPoint, so that is the place for her to check again later.

Her IT team can also confirm that she is among the assigned users. The admin chose that audience on the Users screen, with options such as **Just me**, **Specific users/groups** or **Entire organization**, and can change it later without redeploying.